**The compatibility layer's intended job: testing, not production**

Anthropic's OpenAI SDK compatibility layer, which accepts requests from an official OpenAI SDK and answers them with Claude models, is built primarily for testing and comparing model capabilities. For most use cases it is not considered a long-term or production-ready solution. Anthropic points developers to the native Claude API for the best experience and for the full feature set, which includes PDF processing, citations, thinking, and prompt caching.